**Worked example: tightening the types on a Claude API call in Ruby**

A request written quickly with the Anthropic Ruby SDK often uses hashes and literal symbols:

```ruby
anthropic = Anthropic::Client.new
message = anthropic.messages.create(
  max_tokens: 1024,
  messages: [{role: "user", content: "Hello, Claude"}],
  model: :"claude-opus-5-6",
  service_tier: :auto
)
```

This works. Enum parameters are "relaxed" and take literals, and hashes are allowed, although they are not typesafe. In a project that uses the Sorbet type checker, the SDK's comprehensive RBI type definitions support a stricter version, and the SDK has no `sorbet-runtime` dependency.

```ruby
message = anthropic.messages.create(
  max_tokens: 1024,
  messages: [Anthropic::MessageParam.new(role: "user", content: "Hello, Claude")],
  model: Anthropic::Model::CLAUDE_OPUS_5_6,
  service_tier: Anthropic::MessageCreateParams::ServiceTier::AUTO
)
```

The message is now a typed object, and the constants preserve their tagged types. Those constants are tagged symbols, not `T::Enum` instances, which the SDK cannot supply without `sorbet-runtime`. At runtime `ServiceTier::AUTO` is the primitive `:auto`, while `T.reveal_type` reports `T.all(Anthropic::MessageCreateParams::ServiceTier, Symbol)`.

To assemble a request before sending it, build the full Params class and expand it with a double splat:

```ruby
params = Anthropic::MessageCreateParams.new(
  max_tokens: 1024,
  messages: [Anthropic::MessageParam.new(role: "user", content: "Hello, Claude")],
  model: Anthropic::Model::CLAUDE_OPUS_5_6
)
message = anthropic.messages.create(**params)
```

Both `params` and `message` descend from `Anthropic::Internal::Type::BaseModel`, the parent of every parameter and response object. Known fields can be destructured with `message => {content: content}`, and `message[:content]` style access reaches unknown fields too. For output, there is pretty-printing of instances and classes, plus `#to_h`, `#deep_to_h`, `#to_json` and `#to_yaml`. Comparing with `==` checks values, so two responses with identical values are equal.